# Investigation guide: Claude Code cost totals rose after an upgrade

A step up in `claude_code.cost.usage`, the OpenTelemetry metric in USD that Claude Code increments after API requests, can come from a change in what is counted. Work through these checks before concluding that people are using Claude Code more.

**Did the upgrade reach v2.1.326 or later?** From that version, the counter includes Claude Code's own auto mode classifier requests when the session uses credentials such as an API key, a cloud account, or an Enterprise `/login` sign-in. Totals for those sessions can rise after the upgrade.

**Did it reach v2.1.324 or later?** Break the metric down by `query_source`, the category of the subsystem that issued the request. The possible values are `"main"`, `"subagent"`, `"auxiliary"`, `"plugin_model_complete"`, and `"plugin_model_classify"`. The final two mark requests that a mod makes with `$.model.complete` or `$.model.classify`. Claude Code counts those requests from v2.1.324, so they can add to a total that didn't include them earlier.

**Did the mix of requests change?** Three further attributes show how each request ran:

* `model` is the model identifier, for example "claude-sonnet-5".
* `speed` is `"fast"` when the request used fast mode, and it is absent otherwise.
* `effort` is the effort level applied to the request: `"low"`, `"medium"`, `"high"`, `"xhigh"`, or `"max"`. It is absent when Claude Code sends no effort level, for example on a model that doesn't support effort.

Because `speed` and `effort` can be absent, include the data points that lack them when comparing periods.